Claude Code skills can be shared in four ways: through project repositories, plugins, enterprise managed settings, and custom subagents. A skill is guidance written down once that Claude Code reads automatically when a request matches it. The Claude Academy course "Introduction to agent skills" teaches how to share skills through each of these routes.